About 60s after an agent's last turn, its sandbox in the claude-quickstarts `openshell/` demo is stopped, and a stopped sandbox does not load a new policy until its next start. An update made then is still stored and takes effect at that start. A command told to wait for the load, however, ends with exit code 124 and `Timeout waiting for policy version N to load`. The runbook therefore reserves the `--wait` flag of `openshell policy update` for times when a worker is running.